An event-planning assistant searches venues and caterers with tools on Claude Sonnet 5.5. Its Messages API requests set the thinking type to `between_tools`. The developer wants to try Claude Opus 5.6 on complicated wedding bookings and plans to reuse the request body unchanged.

That body won't work, because Claude Opus 5.6 rejects the `between_tools` thinking type. The fix is to omit `thinking` or set its type to `"adaptive"`; adaptive thinking is on in both cases.

Three more differences from Claude Sonnet 5.5 affect the trial. Claude Opus 5.6 has higher input and output prices. It has a data retention requirement, and a request that doesn't meet it can return a 400 error. Its default effort is lower too. The list isn't complete, so the developer also follows the Claude Sonnet 5.5 migration checklist when changing `claude-sonnet-5-5` to `claude-opus-5-6` on the Claude API.